`./workshop breakout customer-support` is the command that starts the customer-support breakout in Anthropic's agent-sdk-workshop repository. It is run from the repository root:

```bash
./workshop breakout customer-support
```

The breakout it launches is an exercise in building a tier-1 support agent, one that triages tickets, searches a knowledge base, and either resolves or escalates each ticket in a mock queue of four.